Four of the 24 tools in one Claude marketplace listing are written in lowercase with underscores, unlike the other twenty, which have names such as `ReportingTool`. These four link tools are `standardized_financial_reports_link_tool`, `financial_health_report_link_tool`, `finance_geo_segment_report_link_tool` and `corporate_overview_link_tool`. They belong to the D&B Hoovers connector for Claude, which serves sales and revenue teams.